Claude needs context before it can create battlecards, the competitive reference cards that sales reps use, that reflect real selling situations. Three kinds of detail are needed: information about the user's own product, information about the competitor that the card covers, and a description of the typical sales scenarios that the team faces. A user planning a card on a rival such as DataGuard supplies Claude with details on what their company sells, on DataGuard itself, and on how their sales situations usually unfold.